**Finding a message in a mailbox you share with colleagues**

Someone with delegate access to a team mailbox can ask Claude to look through it. The test is whether the mailbox opens for you in Outlook; if it does, Claude is able to search it as well. That holds whether you were given the whole mailbox or just a folder, such as the inbox of another person's mailbox. This comes from connecting a work or school account, the kind a company or school issues, through Claude's Microsoft 365 connector.